**Did the server accept the new tool config?**

Before a full eval pass on a Claude-powered app whose tool config has just changed, that question gets answered with a single case. The developer looks for acceptance of the setting and, if the response exposes it, for the value echoed back. Model parameters and `effort` call for the same test, because they too are validated server-side at create or call time, unlike prompt content. Eval hill-climbing calls these settings config-surface levers and the one-case test a premise probe.